**I'm new to automation tools. Am I right that with the Workato plugin in Claude I can just describe a business process in ordinary words and have it built?**

That matches what the plugin's listing in the Claude marketplace claims. In the listing's words, the Workato plugin lets users "Build and deploy sophisticated business process automations using natural language commands for streamlined operations." A natural language command is an instruction written in everyday wording. The claim covers two steps, building an automation and deploying it, and the listing gives streamlined operations as the purpose. The listing is at claude.com/marketplace/plugins/workato, where the plugin can be added to Claude.